Haruka teaches high school chemistry in Osaka and recently married into a family whose language she barely speaks. A friend who attended Anthropic's event in Tokyo mentioned a talk by someone from a Japanese university who had built his own software for a similar problem with his partner, and Haruka wanted the exact title and speaker so she could look it up.

The talk was on the Code w/ Claude 2026 Tokyo agenda as "Code for loved ones: Building customized software to bypass language barriers with my girlfriend." Siyuan Yan (Matt) of Kyushu University presented it on the Builder stage, one of the event's session tracks, from 10:45 to 11:15 Japan Standard Time. In the same slot, the Founder stage hosted Wonjin Hur of Myrealtrip with "From Claude prototype to production: How Myrealtrip builds and ships AI workflows."